Rosa, a newsroom editor, changed her channel's default model in Slack this morning. By noon one of two ongoing threads was answering on the new model and the other wasn't, which looked like a bug.

Both threads are behaving as Claude Tag intends. When a channel gets a new default, a thread that is already running adopts it the next time anyone posts a message there. The exception is a thread where somebody previously asked Claude to switch models: that thread keeps its model and doesn't follow the new channel default. Rosa's second thread had such a request yesterday. To bring it onto the new model, she asks Claude to switch in that thread and checks the footer of the reply after the acknowledgment.